**Q:** My contract-review agent already uses dynamic workflows and works well. I'd like to reuse it as a worker in a bigger agent's workflow runs. Possible?

**A:** Not as it is configured. In Claude Managed Agents (beta), an agent that has `multiagent` set can't be listed in another agent's `workflows.predefined_agents`, the list of existing agents that a workflow run can use. It also can't be put in another agent's roster, the set of agents that a coordinator delegates to. The restriction covers either type of `multiagent` block, so switching types doesn't get around it. An agent that serves as a roster member or a predefined workflow agent has to be one without `multiagent` set.